# Choosing where Claude Code runs your code

Claude Code offers four execution environments, meaning four answers to the question of which machine Claude uses to edit files and run commands. They are Local, Cloud, SSH, and Remote Control. Pick one by looking at where the code lives and where you want it to execute.

**The project is on your computer and depends on your installed tools.** Stay with Local, which is the default. Code runs on your machine, with full access to your files, tools, and environment.

**You want to hand a task off, or the repository isn't on your computer.** Choose Cloud. Code executes on Anthropic-managed VMs, or on self-hosted environments that your organization operates. Offloading tasks and working on repositories you don't have locally are its two use cases.

**The code sits on a remote machine you can log in to over SSH.** Choose SSH. A dev box or your own VM is the typical target. You work on the code on that machine from the desktop app, in an SSH session, and the commands run on the remote machine.

**You prefer the web UI, but the work should happen on your own computer.** Choose Remote Control. A browser controls the session, while execution and your files remain local.

| Situation | Environment | Code runs on |
| - | - | - |
| Ordinary work on a local project | Local | Your machine |
| Offloaded task, or repository not held locally | Cloud | Anthropic-managed VMs or self-hosted environments |
| Code on a dev box or your VM | SSH | That remote machine |
| Web UI with local execution | Remote Control | Your machine |